**Environment variables in the Claude Code Bash sandbox**

Bash sandboxing in Claude Code limits where Claude's shell commands write files and which hosts they reach, but by default it does not hide environment variables from them. A sandboxed command has access to Claude Code's environment. If you exported a secret such as `GITHUB_TOKEN` into that environment, sandboxed commands can see it. Protecting an environment variable requires adding your own entry to the sandbox's settings.